Reviewing a colleague's pull request for a flight-price tracker, a tech lead finds this opening message sent to the agent: "Use fares API key abc123 for your lookups." The author explains that it was the quickest way to get authenticated calls working, and offers to move the line to the system prompt.

Neither place is acceptable on Claude Managed Agents. API keys put in the system prompt or in user messages persist in the session's event history, so they remain there after the lookup is done.

The key belongs in a vault, Anthropic's managed credential store, as an `environment_variable` credential: the sandbox sees a placeholder, and the real value is substituted at egress for allowed hosts. Where that doesn't fit, as on self-hosted sandboxes, which don't yet support that credential type, a custom tool lets the tracker's own backend hold the key and make the call.